A session in a Claude Code self-hosted environment (public beta, Team and Enterprise plans) runs without the instructions from Anthropic's control plane if its wrapper script or `command` hook loses a prompt file flag. Forwarding every argument unchanged prevents that:

```bash
exec "$CLAUDE_RUNNER_CLAUDE_BIN" "$@"
```

Runners older than v2.1.281 sent the prompts as inline text with `--system-prompt <text>` and `--append-system-prompt <text>`. From v2.1.281, the system prompt and appended system prompt are written to files under `CLAUDE_CONFIG_DIR`, and their paths arrive as `--system-prompt-file <path>` or `--append-system-prompt-file <path>`.